The environment's sandbox for a Claude Managed Agents (beta) session starts provisioning as soon as the session is created. This holds even for a session created without `initial_events`, the optional array of events sent at creation, where no event has arrived and no work has begun. Because provisioning starts at creation, the agent's first tool call does not wait on it.